Registering your own bucket for the Enterprise Frontier Safeguards beta doesn't activate it. A bucket that has passed **Test setup** but isn't used by any workspace appears in the Claude Console as **Ready**, and an Amazon S3 bucket in that state has the Admin API `status.type` `available`. A bucket still waiting on a passing test sits one step earlier: the API value for Amazon S3 is `pending_configuration`, and the Console calls it **Needs setup**.